**Study notes: Slack, the web and review uploads in Claude Code 2.1.280**

The Claude Code changelog records changes to several surfaces under each version number. These notes cover four entries from version 2.1.280.

**Claude Tag in Slack.** Claude's threads in Slack channels received three of Slack's native elements: the Working indicator, the Stop button and the thread title. Remember two behaviors. The Working indicator remains visible until Claude finishes, and pressing Stop interrupts the task.

**Claude Code on the web.** The setting with which an admin turns Routines on or off changed location. The path to memorize is Admin settings → Capabilities → Remote sessions. An admin who starts from the Claude Code admin page finds a link to it there.

**`/ultrareview` uploads.** The upload step was improved to keep renamed copies of key files on the user's machine too. The two examples given are `id_rsa copy` and `kubeconfig (1).yaml`.

**Code Review check run.** If REVIEW.md instructions exceeded a size limit and were cut or left out of a review, the check run now states this, naming the file and the limit.

**Self-test**

1. What ends Claude Tag's Working indicator? It stays up until Claude finishes.
2. Under which heading in Capabilities is the Routines setting? Remote sessions.
3. Does `/ultrareview` upload `kubeconfig (1).yaml`? No, as of 2.1.280 it stays local.
4. Which two details does the check run name? The file and the limit.